**Q: Coming from systems where replies must match request order, I queue my tool results and release them first in, first out. Does Claude Managed Agents need that with async tools?**

No, you can remove the queue. When a session was created with async tools, so that the agent continues while calls run, the client can answer calls in any order, and it can do so while the status is still `running`. A quick lookup that was requested second can report before a slow export that was requested first. Each result names its call by ID, as in this Python example:

```python
client.beta.sessions.events.send(session.id, events=[{
    "type": "user.custom_tool_result",
    "custom_tool_use_id": call.id,
    "content": [{"type": "text", "text": text}],
    "is_error": False,
}])
```

Each call gets at most one result.